**Fields of an environment object**

An environment object in the example response of List Environments (`GET /v1/environments`, a beta method of the Claude API) has ten fields: `id`, `archived_at`, `config`, `created_at`, `description`, `metadata`, `name`, `type`, `updated_at` and `scope`. In that example `type` is `"environment"`, `scope` is `"organization"` and `archived_at` is null. Below, `config` is shortened to its `type`.

```json
{
  "id": "env_011CZkZ9X2dpNyB7HsEFoRfW",
  "archived_at": null,
  "config": { "type": "cloud" },
  "created_at": "2026-03-15T10:00:00Z",
  "description": "Python environment with data-analysis packages.",
  "metadata": {},
  "name": "python-data-analysis",
  "type": "environment",
  "updated_at": "2026-03-15T10:00:00Z",
  "scope": "organization"
}
```